**Which Claude models forget their earlier reasoning mid-conversation, and what sets it off?**

By default, Claude Haiku 4.5 does, and so do Claude Sonnet 4.5, Claude Opus 4.1, Claude Opus 4 and Claude Sonnet 4 on platforms that still serve them. These models hold on to thinking blocks (the parts of a response that carry Claude's reasoning) only for the turn in progress.

The trigger is any user message that isn't a tool result. As soon as one arrives, every earlier thinking block leaves the context. Stripped thinking no longer uses the context window and isn't billed. Models such as Claude Opus 5.5 and Claude Haiku 5.5 keep thinking from all earlier turns instead, and thinking block clearing can change the default in either direction.